Lena leads a design team and has to tell her director how many accessibility problems a new onboarding flow has and how serious they are. The accessibility-review skill, part of the Design plugin in Anthropic's knowledge-work-plugins repository, has an output template for this: a Markdown audit report against the WCAG 2.1 AA standard. It opens with a summary that counts issues by severity:

```markdown
### Summary
**Issues found:** [X] | **Critical:** [X] | **Major:** [X] | **Minor:** [X]
```

Four findings tables follow, one each for Perceivable, Operable, Understandable and Robust. They share the same columns:

```markdown
| # | Issue | WCAG Criterion | Severity | Recommendation |
|---|---|---|---|---|
| 1 | [Issue] | [1.4.3 Contrast] | 🔴 Critical | [Fix] |
```

The summary line gives Lena's director the totals. The tables give her designers each issue's WCAG criterion, its severity and the recommended fix.